Kenji, an estimator at a fabrication shop, turned down a job last month. He worries it will reappear in next week's reminder of customers who have not replied, since that customer never answered the questions either.

It will not. The intake form contract in Anthropic's claude-for-manufacturing plugin holds that a decision is never made stale. Each inquiry has an `inquiry_state` (open, stale while waiting on the customer, or superseded) and a `bid_decision_state` (whether a human has ruled). An inquiry whose `bid_decision_state` is `declined` is skipped by every stale check.

The reason is that the inquiry has already been ruled on. Surfacing it as *waiting on the customer* would put decided work back in the unbid book, and Kenji's declined job would look like something still to be quoted.